The slack-search skill, in the partner-built Slack plugin of the GitHub repository anthropics/knowledge-work-plugins, lists Boolean operators and parentheses among its common pitfalls. It warns that `AND`, `OR` and `NOT` are not supported in Slack search, and that search terms should not be grouped with `()` because parentheses don't work. As replacements, it points to spaces, which act as an implicit AND, and to `-`, which handles exclusion.